A chess-coaching site's build pipeline needs to ship a folder named `coach_skill/` to Claude Platform. The folder compresses to 12 MB but unpacks to 41 MB, mostly archived games.

The folder is a custom Agent Skill (instructions, scripts and resources for Claude), and uploading it makes it available in a workspace. The total upload must be under 30 MB measured uncompressed, so this bundle is too large whatever its zipped size. The archived games need trimming first.

After that, there are several ways to upload. One is a zip archive:

```bash
zip -r coach_skill.zip coach_skill/
```

Another is to send individual file objects. To upload a whole directory, use `files_from_dir()` in the Python SDK (imported with `from anthropic.lib import files_from_dir`), `Upload::from_dir()` in the Rust SDK, or `ant apply` in the CLI.